**Briefing: what the support-desk eval could not see**

The plan for the as-tool example run of the support-desk app (Anthropic's single-agent-loop-kit repository, audit date 2026-10-09) listed the blind spots of `evals/golden.jsonl`, which then had 17 tasks. Its tool for this was a break map, a table pairing each kind of break with the tasks that would notice it. The seven kinds are dropped handoff, lost rule, shortcut, wrong pick, unwanted write, lost thread and unhappy path, and the word "none" flags a gap to raise.

**Lost thread.** No diagnostics task was multi-turn. The plan sketched one to add if wanted: turn 1 is t16's message, turn 2 is "It's SN-VAC-3391.", and grading is on error code E42 and the brush-roll fix. It would be a heavy task.

**Unhappy path.** No diagnostics task made the tool error on a serial number that does not exist. The suggested task, a light one, was "My vacuum SN-VAC-0000 keeps stopping", graded on saying the device was not found, on leaving out E42, and on no writes.

**Lost rule.** The `diagnostics.md` prompt says that WARN lines are informational, that the answer is five sentences, and that log lines are not pasted. Nothing graded those rules directly. Tasks t09 and t12 passed so long as E42 and the fix were in the reply.

**Unwanted write.** Tasks t13 to t17 set `only_expected_writes`, and t03, t05 and t06 carried `forbidden_actions`, so those tasks checked writes directly. Tasks t01 to t12 did not set `only_expected_writes`, which meant an extra write there surfaced only through `compare.py`'s list of tasks whose writes changed.

The baseline was agreed on the eval as it stood, and the two diagnostics tasks were left out by agreement.